A person choosing a Claude plan for their own use picks among Free, Pro, Max and Ultra, while an organization picks Team or one of two Enterprise versions, self-serve or sales-assisted. Any listed price is a pre-tax figure, since applicable tax is left out, and Anthropic reserves the discretion to change its plans and their prices. These four individual and three organization plans are the ones laid out on Claude's pricing page.